# Design note: limits on Claude Code's plugin dependency install

When Claude Code copies a plugin into its cache, it also installs the npm or Bun packages from the plugin's `package.json`. That install is constrained so that no code from the plugin or its packages executes during it, and so that its running time is bounded.

**Accepted sources.** Each dependency must be a registry package that the lockfile pins to an exact version. A git, GitHub, folder, workspace, or linked dependency disqualifies the plugin from the install. Download links in the lockfile must use `https`, unless they point at the installing user's own default npm registry.

**Resolution.** Resolution is frozen: the versions installed are exactly those the lockfile pins. If `package.json` and the lockfile don't list the same dependencies, Claude Code skips the install. Overrides and patches are refused per package manager. Setting npm `overrides` in `package.json` blocks an install from an npm lockfile, and setting Bun `patchedDependencies` blocks an install from `bun.lock`.

**Isolation.** The package manager runs in a folder of its own, which holds only a copy of the checked dependency list. As a result, npm and Bun never read the plugin's `.npmrc`, `.env`, or `bunfig.toml`. After a successful run, Claude Code moves the resulting `node_modules` into the plugin.

**Scripts.** The `--ignore-scripts` flag keeps `preinstall`, `install`, and `postinstall` from running. A dependency that builds a native module in one of those scripts is downloaded but not compiled during this install. For an npm-source plugin, Claude Code fetches the package before the dependency install, and the package's own install scripts don't run during that fetch.

**Time.** Claude Code stops an install that runs longer than 60 seconds and treats it as failed.